**The line chart example in fsi-strip-profile**

The fsi-strip-profile skill in the investment-banking plugin of Anthropic's anthropics/financial-services repository offers a PptxGenJS line chart example intended for the slides that follow the first page of a company profile. It spans the full width of a 4:3 slide, uses `pptx.charts.LINE`, turns on `showValue` and `lineSmooth`, sets labels at 11pt and gives the title 14pt bold. The revenue figures are sample data.

```javascript
slide.addChart(pptx.charts.LINE, [{
  name: 'Revenue ($B)',
  labels: ['FY21', 'FY22', 'FY23', 'FY24', 'FY25E'],
  values: [44.5, 46.7, 48.5, 51.4, 54.2]
}], {
  x: 0.3, y: 1.2, w: 9.4, h: 5.5,
  showValue: true, lineSmooth: true,
  dataLabelFontSize: 11, catAxisLabelFontSize: 11, valAxisLabelFontSize: 11,
  titleFontSize: 14, titleBold: true
});
```